**Q: Curious how async tools work under the hood in Claude Managed Agents. Where do the calls come from, and can I log that part?**

In a session created with async tools, the agent writes scripts that call its tools, and Anthropic's servers run those scripts. You can't log the scripts from the event stream, because no event shows one.

The individual calls are visible. Every call that runs still produces its usual events, so a call to one of your custom tools shows up as an `agent.custom_tool_use` event, just as you'd expect. Build your logging and your tool handling on those per-call events. Handle each one when it arrives, because the session stays `running` while anything else can continue and might never go idle for a call that waits on you.